Someone who logs Claude Code's raw API request and response bodies to a directory also gets a running record there, with one line per logged response and no message content in any line. That record is `index.jsonl`. It appears when the OpenTelemetry setting `OTEL_LOG_RAW_API_BODIES` has the value `file:<dir>`, and it sits next to the `.request.json` and `.response.json` files that hold the bodies. Those body files can include the system prompt, earlier turns, and tool results.

```bash
export OTEL_LOG_RAW_API_BODIES=file:/tmp/api-bodies
```

Raw bodies aren't logged by default, and a value placed in project or local settings has no effect.